**Q: Setup failed partway through installing our MCP tunnel for Claude Enterprise. On the second try it went through. What comes next?**

A: Go back to the install and finish it. When setup passes, you complete whatever install or procedure it interrupted. As another example, someone rebuilding a lost Docker Compose `data/` directory returns to the remaining rebuild steps, such as creating both containers again.

The other branch is for a setup run that passed and interrupted nothing. In that case, check whether to switch to a certificate authority (CA) that setup added, which has its own procedure.

Since your run interrupted an install, finishing that install is your next step.